Workload Identity Federation is where the access token for a link-status check comes from in Claude Platform OAuth linked billing (beta). The app's workload obtains the token for the app's operator service account, and the federation rule behind it must have the `workspace:developer` scope, which is the default. With cURL, the token can be passed to `GET /v1/user_profiles/{id}` through an environment variable:

```bash
-H "authorization: Bearer $ANTHROPIC_AUTH_TOKEN"
```

Define `ANTHROPIC_AUTH_TOKEN` only in the place where cURL runs. The Anthropic SDK and CLI would otherwise use its value in place of federation.